**Q: I want to build an agent on Claude but not operate the process it runs in. Is that the Agent SDK?**

That would be Claude Managed Agents, which runs agents in Anthropic's managed infrastructure. The Claude Agent SDK is the opposite choice on hosting: you use it to build agents that run in a process you operate. The third higher-level option, Claude Code, serves a different purpose. It is an agentic coding tool, meant for delegating coding tasks to Claude. All three supply the agent loop, tool execution, and runtime. Pick Claude Code to hand off coding work, the Claude Agent SDK to run your agent in your own process, and Claude Managed Agents to have Anthropic's infrastructure run it.